`cursor: null`, when returned by a server in the MCP Events extension (Beta, `io.modelcontextprotocol/events`), signals that an event type has no addressable history. A cursor is normally a server-defined position from which a client resumes, but replay is optional and is decided separately for each event type. For a type with a null cursor, the client begins from the present moment every time it subscribes, and it accepts that whatever occurred while it was disconnected can't be recovered.